HTTP status 400 and HTTP status 403 are the statuses attached to the specific errors of `POST /v1/organizations/rbac_groups/{rbac_group_id}/members`, the Claude API's Add RBAC Group Member call in the Claude Enterprise-only RBAC Groups API. Reading `error.details.error_code` in the response body tells them apart. Status 403 goes with `sandbox_egress_restricted`, while status 400 is shared by `rbac_group_owner_access_unconfirmed` and `rbac_group_grants_owner_access`. The call can also fail with one of the general HTTP errors.